**Q: Claude Code is acting strangely and I suspect one of my hooks or plugins. I'm new to this. Can I start it with all my custom stuff switched off?**

Use safe mode, which Claude Code 2.1.169 added for troubleshooting. Start the tool with the `--safe-mode` flag:

```bash
claude --safe-mode
```

The release also provided `CLAUDE_CODE_SAFE_MODE` as a counterpart to the flag. In safe mode, Claude Code starts with all customizations disabled. That covers CLAUDE.md, plugins, skills, hooks and MCP servers. Because everything on that list is off at once, you can check whether the odd behavior still appears without your hooks and plugins loaded.